**Q: We run an OpenTelemetry collector. Can Claude Desktop on 3P feed it, and is the export purely metadata?**

Claude Desktop on third-party (3P), the mode that uses your own configured inference provider, can export session activity to your OpenTelemetry collector. The export is metadata only by default, and prompt and tool content requires an explicit opt-in.

Two additions can bring other text into the export:

- **Skill scanning:** if you turn it on, the export also carries records of scan results, and a record's summary can quote the skill or plugin.
- **Ratings:** in Claude Desktop 20.3155.0 or later, the export also carries users' ratings of Claude's replies, with the comments that users type.

This export is independent of the crash reports and product analytics sent to Anthropic.